An open-source maintainer learns that one undocumented flag in her file server, set by itself, stops a login check. She wonders whether a review aimed at combinations of settings would list this among its results or skip it entirely.

The Configuration Interaction Audit, stage 3 of the attack-surface-analysis skill in the Claude Security plugin for Claude Code, does neither. An implicit disabling finding, where options jointly stop, empty out or bypass a security-relevant feature, requires a minimal disabling set of size two or more. In other words, no single option's value alone may produce the effect. Her flag works alone, so it is an undocumented single-option disable and lies outside the audit's scope. Claude is still told to flag it to the user as a byproduct.